`files/research_notes/` is the directory where the `/research` slash command directs that findings be saved in the research-agent demo of Anthropic's claude-agent-sdk-demos repository. The command's fourth step, Output Requirements, names this location and adds two further conditions: the files should have clear, descriptive filenames, and source URLs should be included for citations.